At a retail chain, an inventory agent built on Claude is set to run on a timer, but staff also start it by hand. Oskar, the administrator, wants to separate the automatic runs from the manual ones and see which time slot each automatic run belonged to.

The `trigger_context` field in List Deployment Runs (`GET /v1/deployment_runs`, Claude API, Managed Agents beta) gives him both. A run fired by the deployment's cron schedule has `"type": "schedule"` and a date-time `scheduled_at`:

```json
"trigger_context": {
  "scheduled_at": "2019-12-27T18:11:19.117Z",
  "type": "schedule"
}
```

`scheduled_at` is the UTC instant at which the cron expression matched in the configured timezone, before jitter is applied. At most one run is recorded per pair of `deployment_id` and `scheduled_at`. Runs started by hand show `"type": "manual"` instead, and `trigger_type=schedule` filters them out.